**Four ways to describe an MCP server, one Python type**

An MCP server in the Python Agent SDK can be configured in four forms: over stdio with a `command`, over SSE with a `url`, over HTTP with a `url`, or in-process with a server `instance`. Each form has its own config class. The single name that covers all four of them is the union `McpServerConfig`.

```python
stdio = {"command": "my-mcp-server"}                           # McpStdioServerConfig
sse = {"type": "sse", "url": "https://example.com/sse"}        # McpSSEServerConfig
http = {"type": "http", "url": "https://example.com/mcp"}      # McpHttpServerConfig
# my_server is an MCP Server instance
sdk = {"type": "sdk", "name": "local", "instance": my_server}  # McpSdkServerConfig
```